**How can I confirm that calls reach the MCP server as the right agent? Will the credential validation endpoint report that?**

That endpoint can't help. The validation endpoint in Claude Managed Agents is for OAuth credentials, and it doesn't support `wag` credentials, the type used by workload authorization grants (beta, by request).

Verify with real traffic. Run a session that references the vault and send a message requiring one of the server's tools. Then look at the other end: if the MCP server offers logs or a dashboard, find the call there and check that it is listed under the agent you expect. Each agent's grant carries its own agent ID, even when several agents share a vault, so the call should appear under the calling agent's identity.